**When the API drops Claude Sonnet 5.6 thinking blocks**

Thinking blocks contain the reasoning that Claude Sonnet 5.6 produced on earlier turns, and the API drops them in two situations. One is a change of model: only Claude Opus 5.6 receives the reasoning, and for any other target model the blocks are dropped. The other is a change of account: the blocks work only in the account that produced them or in a linked account. Stored conversations should therefore be replayed through their original account.